# Code review: summarizing agent proxy activities in Python

This function handles parsed JSON activities from the Compliance API's `GET /v1/compliance/activities` that concern Claude Code agent proxy profiles. Provisioning links are the one-time links that let a non-owner submit a credential to a profile.

```python
def summarize(a):
    a.pop("link_id", None)  # secret
    t = a["type"]
    if t == "ccr_agent_proxy_provisioning_link_enabled":
        return {"submitter": a["actor"]}
    if t == "ccr_agent_proxy_provisioning_credential_rejected":
        return {"submitter": a["actor"]}
    if t == "ccr_agent_proxy_profile_updated":
        if not a.get("plugin_ids_removed"):
            return {"note": "no plugins removed"}
```

**Comment 1: keep `link_id`.** It is a correlation identifier, not a bearer credential, because redeeming a link requires an org-member session. Dropping it discards the key that ties a link's activities together.

**Comment 2: wrong person on the enabled branch.** The actor there is the organization owner who enabled the credential. To get the submitter, read the actor of the prior `ccr_agent_proxy_provisioning_link_submitted` activity.

**Comment 3: wrong person on the rejected branch.** The owner is again the actor, but no lookup is needed, since `submitted_by_user_id` (like `user_01HX...`) is on the activity. The summary should also say that the credential and its disabled rule were deleted and the link revoked. `credential_id`, `link_id`, `profile_id` and `rule_id` are available for that.

**Comment 4: an empty list proves nothing.** `plugin_ids_removed` is optional, sorted and capped at 100 entries, like `plugin_ids_added`. It may be empty for an organization that uses customer-managed encryption keys, or when that is not known. Check `plugin_ids_incomplete`.

```python
def submitter(a, submitted_by_link):
    if a["type"] == "ccr_agent_proxy_provisioning_link_enabled":
        return submitted_by_link[a["link_id"]]["actor"]
    if a["type"] == "ccr_agent_proxy_provisioning_credential_rejected":
        return a["submitted_by_user_id"]
```

`submitted_by_link` maps each `link_id` to its submitted activity.